Comments left on an architecture diagram end up as copyable text: an opening line naming the project's architecture and the layers in view, followed by each piece of feedback under its component name and file path.

```
This is the [PROJECT NAME] architecture, focusing on the [visible layers].

Feedback on specific components:

**Auth Middleware** (src/middleware/auth.ts):
This should validate JWT tokens and extract user context.
```

Nothing the user did not add appears as a comment, and a partial view is flagged by stating which layers are visible. These rules define the prompt output of the playground skill's code map template in Anthropic's Playground plugin.